**Does the EFS transcripts role get `s3:GetObject`?**

It does not: the transcripts role's policy, in the Terraform setup for a customer's Amazon S3 bucket under Enterprise Frontier Safeguards (EFS), omits that action for every source identity. Removal relies on two other permissions, listing versions under `transcripts/*` and permanently deleting them with `s3:DeleteObjectVersion`. The role holds that pair across `transcripts/*` when it acts with the source identity (`aws:SourceIdentity`) `anthropic-efs-transcripts-removal`. Anthropic publishes the Terraform so that policies like this can be reviewed; customers run only the file from the **Connect storage** dialog box.